Text that Anthropic adds for Claude can be part of a `user` message in any remote session transcript from the Compliance API, which serves Claude Enterprise organizations. The transcript omits some of it and does not always mark what remains. In Claude Tag and the new projects experience, some added text sits between `<system-note>` or `<session-context>` tags, but a person can type those tags too. Scans and reviews should include whatever lies between them.